**Reference: Claude Code environment variables and emitted fields, 2.1.118–2.1.120**

*Variables that you set*

**`DISABLE_UPDATES`** (2.1.118) shuts off all update paths completely. A manual `claude update` is blocked too, which is why it counts as stricter than `DISABLE_AUTOUPDATER`.

**`ENABLE_TOOL_SEARCH`** is the opt-in for tool search on Vertex AI. Claude Code 2.1.119 disabled that feature by default on Vertex AI to avoid an unsupported beta header error.

**`ANTHROPIC_DEFAULT_*_MODEL_NAME`** and the matching **`_DESCRIPTION`** overrides have been honored by the `/model` picker since 2.1.118 when a custom `ANTHROPIC_BASE_URL` gateway is in use.

*A variable that Claude Code sets*

**`AI_AGENT`** runs in the other direction. Starting with 2.1.120, Claude Code sets it for subprocesses so that `gh` can attribute traffic to Claude Code.

*Fields that Claude Code emits*

Version 2.1.119 enlarged two outputs. In OpenTelemetry, `tool_use_id` appears on the `tool_result` and `tool_decision` events, and `tool_result` additionally reports `tool_input_size_bytes`. In the JSON passed to the status line on stdin, `effort.level` and `thinking.enabled` are included.

*Related flags*

The release that brought the gateway overrides, 2.1.118, also widened session lookup. `--continue` and `--resume` locate a session that had added the current directory by way of `/add-dir`.